**Halfway through a conversation I realized a URL-hosted PDF might change. Can I just switch that block to a `file_id` now?**

Doing so would itself be an edit. Preserved thinking on the Claude API requires the conversation before a replayed `thinking` block to stay as it was sent, and changing an earlier image or document block from a `url` source to another source alters that block.

The choice has to be made up front. When an image or document will be referenced across turns, send it as a `file_id` or as base64 starting with the first request that includes it. For a block already sent by URL, the check compares bytes, so it keeps passing on a rotated URL as long as the content matches the first fetch.